**Q: Why would anyone save agent output under its file ID? A folder full of IDs is unreadable. Can't I use the real name? (Managed Agents, C#)**

The "real name" isn't yours. For a file in a Claude Managed Agents (beta) session, `file.Filename` was picked by the agent or by whoever uploaded the file, so your code shouldn't turn it into a local path. Build the path from `file.ID`, and solve readability by printing the name beside the ID:

```csharp
using var download = await client.Files.Download(file.ID);
await using var target = File.Create(Path.Combine(outDir.FullName, file.ID));
await (await download.ReadAsStream()).CopyToAsync(target);
Console.WriteLine($"{file.ID} {file.Filename}");
```

Here `file` is an item from the session's `client.Beta.Files.List` result and `outDir` is the directory that you created. The printed lines tell you which saved file is which.